The `control` field identifies the security control that a Security posture attestation applies to, with values such as `oauth_conditional_access`. A consumer of the Activity Feed in Anthropic's Compliance API should treat it as an opaque string. The same consumer may meet values of `control`, `action`, or another field that are not among the documented ones, and it should pass those through. Fields that it does not expect should be ignored.